**Now that I've enabled computer use in Claude Desktop's Code tab, will Claude mouse around my screen for every task?**

No. Computer use is the broadest and slowest way Claude has of working with an app or service, so it tries the most precise tool first:

- A service for which you have a connector goes through that connector.
- Shell commands run in Bash.
- Browser work uses the Browser pane or Claude in Chrome, when one is available.
- Running or testing an iOS app uses the iOS Simulator pane, which needs no screen control.

Claude controls your screen only when none of those apply. Typical cases are native apps, hardware control panels and proprietary tools that have no API.